**If I start something in Claude's Chrome side panel on my office computer, is it stuck on that machine? And do my skills work there?**

When the Claude in Chrome side panel runs as a Claude Cowork session, it isn't tied to the machine. That applies on Max, Ultra, and Team plans, on Pro as the rollout reaches you, and on Enterprise where an admin has enabled it.

Each side panel session is saved in your history like any other Cowork session and lives with your Claude account. You can pick it up on the web, in Claude Desktop, or on Claude Mobile. Your skills, plugins, and connectors behave the same way they do in Cowork on desktop, and a skill you save in the side panel can be run from any surface.